The origin line is the first line of a checkpoint, the signed commitment issued for an Access Transparency transparency log (beta, Compliance API). It is also the first thing a verifier examines. Compare it byte for byte with the origin you derived from your organization UUID, which has the form `axt.anthropic.com/<your organization UUID>`. When the two differ, reject the checkpoint immediately. Nothing else is done with it, and signature verification does not begin until the origin line has matched.